**Q: I've evaluated expense tools for years, mostly by comparing feature lists. What does Brex think will set one spend management vendor apart from another as AI improves?**

A: Brex expects feature lists to count for less. Its belief, as reported in Anthropic's customer case study on the company, is that as AI advances, the differentiating value in spend management will move away from software features and toward three things: compliance expertise, partnerships and intelligent automation. The case study names these as areas where Brex excels. It also says that Brex's collaboration with Anthropic and Amazon Web Services (AWS), through which Brex is expanding its Claude-powered spend management capabilities, fits this belief. The view is Brex's own forecast about its market.